**I'm new to Claude Code and want the spinner in a different color. Also, which setting handles ordinary text?**

Both are color tokens, the named colors you list under `overrides` in a custom theme file in `~/.claude/themes/`. The spinner takes its color from `claude`, the primary brand accent, which also colors the assistant label. Default foreground text uses `text`. A third token, `inverseText`, applies to text that sits on top of a colored background, status badges for example.

```json
{
  "base": "dark",
  "overrides": {
    "claude": "#bd93f9",
    "text": "#eeeeee",
    "inverseText": "#111111"
  }
}
```

If the spinner's animated gradient looks mismatched after you change `claude`, override its lighter partner `claudeShimmer` as well. These tokens affect only Claude Code's interface; the terminal application still sets its own color scheme.